**Q: So I've been pasting my examples into Claude prompts as plain paragraphs, input on one line and answer on the next. A coworker says that's sloppy. Does the formatting matter?**

Your coworker has a point: always structure examples with XML tags. Put the example input inside a tag such as `<sample_input>` and the example response inside a tag such as `<ideal_output>`. That structure makes it clear to Claude what each part represents, so the input and the desired response are plainly marked. A tweet sentiment example looks like this:

```
<sample_input>
Great game tonight!
</sample_input>
<ideal_output>
Positive
</ideal_output>
```